At quarter end, an accountant at a software consultancy has to report what the firm spent on cloud services between two dates, how much its discount deals saved, and how the costs divide up internally.

The Archera connector for Claude, listed in the Claude marketplace, covers savings and spend on AWS, Azure and Google Cloud. According to Archera, a user can explore daily savings, costs, premiums, rebates and total cloud spend over any range. Invoices and allocation/showback reports are available as well.

Two of those figures relate to Archera's Guaranteed Commitments, which are standard cloud commitments that Archera stands behind. Premiums are what Archera charges on those a customer chooses to buy, and rebates are what Archera says it gives for what the customer doesn't use. The accountant can ask Claude for these numbers in plain language, naming the date range she needs.